# A conversation about tracing Claude API requests without touching the app

**Developer:** I'd like traces of our Messages API requests and Managed Agents sessions, but I can't ship a release this week.

**Platform engineer:** You don't need one. With OpenTelemetry on Claude Platform, the Claude API can emit a span for each model request and each tool use that it runs, with no code changes. We add a destination, meaning our observability platform's OTLP endpoint and how to authenticate with it, and Anthropic sends the spans there.

**Developer:** Do spans from a Claude SDK travel the same way?

**Platform engineer:** No. SDK spans go directly from your environment to your exporter. The destination is for spans that the API emits.

**Developer:** Can I add it myself? I have the developer role.

**Platform engineer:** That role lets you view destinations. Adding or changing one takes the admin role in our Claude Console organization. We also need credentials for the endpoint, such as an API key, and an OTLP/HTTP endpoint that accepts protobuf encoding at an HTTPS URL on port 443.

**Developer:** Our OpenTelemetry Collector still has its default settings.

**Platform engineer:** Then its OTLP/HTTP receiver listens on port 4318, which doesn't qualify. Either we set the receiver to accept HTTPS on 443, or we place a load balancer or reverse proxy in front of it.

**Developer:** Who has the data once it's delivered?

**Platform engineer:** The service we chose holds it, outside Anthropic, under that service's retention and access controls.